**Briefing: classic Zoom scopes for a Contact Center reporting tool**

This briefing covers the read permissions (OAuth scopes) behind Zoom Contact Center reports, recordings and logs, as listed in `classic-scopes.md`, the classic scope reference in the Zoom plugin for Claude.

**Reports.** Most reporting APIs sit under `contact_center_report:read:admin`, described as "View all contact center report information". Its APIs fall into three groups.

1. *Engagements and journeys:* List engagements, Get an engagement, Get an engagement's events, List historical engagement log data, and List historical Zoom Phone to Contact Center call journey data.
2. *Historical datasets:* engagement, disposition, queue performance, flow performance, agent performance, agent timecard and outbound dialer performance dataset data.
3. *Reports:* historical queue reports, historical detail reports, historical queue's agents reports, historical agent reports by queue, agent leg reports, agent's status history reports and agent's time sheet reports.

**Recordings.** Recording lists have their own scopes. A tool that needs recordings only by queue or by user is served by `contact_center_recording:read`, whose two APIs are List queue recordings and List a user's recordings. List recordings and List engagement recordings are associated with `contact_center_recording:read:admin`, which also includes the queue and user listings.

**SMS and voice logs.** List SMS logs appears under two scopes. `contact_center_sms:read:admin` views all contact center SMS log information, and `contact_center_sms:master` views a sub account's SMS log information. For a sub account's voice call information, the scope is `contact_center_voice_call:master`, associated with List voice call logs.